No load balancer appears anywhere in the small setup behind a community theater's script-notes tool. Its volunteer developer needs the endpoint that publishes signing keys to answer over HTTPS and expects to have to add one.

The endpoint is the SPIRE OIDC Discovery Provider, which serves the discovery document and JSON Web Key Set (JWKS). Anthropic fetches these in `discovery` mode to validate JWT-SVIDs, SPIRE's signed workload tokens, for Workload Identity Federation with the Claude API. The provider must be publicly reachable over HTTPS, and TLS can end in either of two places: a load balancer in front of the provider, or the provider's built-in ACME support. The second option fits here and is a block in `oidc-discovery-provider.conf`:

```text
domains = ["oidc-discovery.prod.example.com"]

acme {
    email        = "platform@example.com"
    tos_accepted = true
}
```